CC BY-NC-SA 4.0 is the license to look up when an educator wants to know the terms of release for the train-the-trainer course that Anthropic created with the American Federation of Teachers. The two partners are named in its 2026 copyright. The course in question is AI Fluency for pK-12 Train the Trainer, available on Claude Academy.